**`--allow-tools` in `claude plugin eval`**

`--allow-tools` grants built-in tools to the runs of Claude Code's `claude plugin eval`, the command that tests a plugin against a suite of cases. Runs have a read-only set of built-in tools without any grant. Every built-in tool beyond that set is denied until you allow it. The example below grants `Bash` and `Write` while evaluating the plugin in the current directory.

```bash
claude plugin eval . --allow-tools Bash Write
```